**403 Forbidden in Claude for M365**

403 Forbidden, or "Access denied", in the Claude for M365 Office add-ins on a third-party platform means the token is valid but lacks the right permissions. On Amazon Bedrock, verify that the IAM role has `bedrock:InvokeModel` permissions. On Google Cloud Vertex AI, verify that the user's Google account has the Vertex AI User role on the project. On an LLM gateway, check the token's scope with the IT admin, including which models it may call.